**Testing a model switcher on the wrong sample**

For an IT helpdesk assistant, a developer has built a small predictor that sends simple tickets to a cheaper Claude model and tricky ones to a bigger one. She evaluates it on her collection of the hardest tickets and finds that it costs more than using the big model alone.

This design is a difficulty router, and a hard subset defeats it: everything routes to the big model, and the routing overhead is paid for nothing. A router's savings exist only on the full traffic distribution, so that is the only frame on which it can be priced. She needs an eval set that reflects the whole ticket mix, easy cases included.

Even then, a projected saving stays paper-only until the predictor that makes the routing decision has itself been tested.